**When `budget` is not supported on Amazon Bedrock**

`budget`, the field that sets an enforced spend ceiling for a Claude Managed Agents session on Amazon Bedrock (beta), may not be supported by the service. In that case `POST /anthropic/v1/sessions` fails with a 400 error that names `budget`, and the session is not created. Retrying the same request does not help. Sending it again without the field yields a session with no spend ceiling, so do that only if you accept uncapped spending.